The AWS credential provider chain started receiving the client's logger in Anthropic's TypeScript SDK for Amazon Bedrock on 2026-06-30, which corresponds to version 0.32.0. Developers who want client middleware need a slightly older minimum, because middleware support shipped on 2026-06-05 in version 0.30.0 of the same package, `@anthropic-ai/bedrock-sdk`.